A release-notes tool built as a Model Context Protocol (MCP) server needs to read its user's GitHub repositories. Tomás, its author, has no clean way to get people to GitHub's permission screen partway through a conversation.

MCP's URL mode elicitation covers this OAuth case. It lets a server direct a user to an external URL for an interaction that bypasses the client. In SEP-1036, the proposal created 2025-07-22, the server starts the flow with an `elicitation/create` request:

```json
{
  "jsonrpc": "2.0",
  "id": 3,
  "method": "elicitation/create",
  "params": {
    "mode": "url",
    "elicitationId": "550e8400-e29b-41d4-a716-446655440000",
    "url": "https://github.com/login/oauth/authorize?client_id=abc123&state=xyz789&scope=repo",
    "message": "Please authorize access to your GitHub repositories to continue."
  }
}
```

The `url` is the authorization page, `elicitationId` uniquely identifies this elicitation, and `message` tells the user why the step is needed. SEP-1036 is Final and records the design as accepted. Later protocol changes appear in the current MCP specification.